**`prefix_mismatch_behavior` doesn't carry over**

`prefix_mismatch_behavior` acts on exactly one Claude API request: the one that includes it. It's a beta setting in `thinking.block_binding`, enabled by `thinking-binding-controls-2026-08-01`, and it governs thinking blocks that fail the prefix check because content before them changed. Sending `"drop_block"` once therefore repairs nothing in the conversation. While the change stays in place, the same blocks are invalid on every later request that sends them. On Claude Mythos 5.1, a later Messages request that sends them with the setting omitted gets a 400 error again.